**Q: I'm new to OpenTelemetry and don't have a backend yet. Can I just look at what the anthropic Python SDK records on my laptop?**

Yes. An in-memory exporter keeps finished spans (the timed steps the SDK records per request) in a buffer you can read. Install `opentelemetry-sdk`, then:

```python
import anthropic
from opentelemetry import trace
from opentelemetry.sdk.trace import TracerProvider
from opentelemetry.sdk.trace.export import SimpleSpanProcessor
from opentelemetry.sdk.trace.export.in_memory_span_exporter import InMemorySpanExporter

provider = TracerProvider()
memory_exporter = InMemorySpanExporter()
provider.add_span_processor(SimpleSpanProcessor(memory_exporter))
trace.set_tracer_provider(provider)

client = anthropic.Anthropic()
client.messages.create(
    model="claude-sonnet-5-5",
    max_tokens=100,
    messages=[{"role": "user", "content": "Hello"}],
)
for span in memory_exporter.get_finished_spans():
    print(span.name, span.attributes)
memory_exporter.clear()
```

`get_finished_spans()` returns the collected spans and `clear()` empties the buffer. When you get a backend, an OTLP exporter can sit on the same provider, so the same spans reach both places. SDK tracing is in beta, and names and attributes can change between versions.